**We forced a `log_expense` tool on Claude Sonnet 4.6. What changes in the tool definition itself for Claude Sonnet 5.6?**

Turn it into a strict tool, because Claude Sonnet 5.6 rejects forced tool use in the Messages API. Add `strict: true` to the tool, and put `additionalProperties: false` on every object in its schema, not only the outermost one. Strict tool use accepts only a subset of JSON Schema, so review the schema's keywords next, and update the code that handles the response. Apply `strict: true` selectively: it belongs only on tools that need it, such as `log_expense` here. The MCP, computer use and browser use toolsets don't accept the setting, so leave it off those entries.